A security reviewer reading a design proposal asks two questions. Could a misbehaving agent edit its own activity log to hide or fake something? And does someone have to rescue the logs before a sandbox is shut down?

For the openshell-policy reference in the anthropics/claude-quickstarts repository, which runs Claude Managed Agents tools in NVIDIA OpenShell sandboxes, the answer to both comes from where the audit collector runs. `agentpolicy collect-audit` runs beside the sandboxes, not inside them, and reads the decisions that each sandbox's supervisor streams to the gateway. Nothing an agent does can rewrite what was already collected, and nothing has to be copied out of a sandbox before it stops. The agent does still choose parts of each line, namely the binary's path, the host and the request path, so the collector checks lines before counting them as use.